During a dry run of a podcast ad-copy tool, a colleague reports what looks like a bug: the approval page arrives with $50 already filled in, a higher amount isn't allowed, and there's no option to skip the limit.

That is intended behavior for a Linked billing app, the beta Claude Platform OAuth feature that bills Claude API requests to a linked organization. The spend cap bounds what the app can bill a customer per month. While the app is in testing, in review, or not approved, these rules hold:

* A cap on the approval page is required, at $50 USD or less.
* The amount field starts at $50 USD.
* **Continue without a limit** isn't offered.
* The cap can't be removed in the Claude Console.

Testing uses real money, charged to the tester's organization, so the dry run should fit inside that amount. The restrictions end when the app is live.